Code that depends on a custom sampling value needs both API version `2023-06-01` and a Claude model that still honours `temperature`, `top_p` and `top_k`. The models that qualify are Claude Opus 4.6, Claude Sonnet 4.6 and Claude Haiku 4.5, joined by Claude Opus 4.5 up to its retirement on 2027-01-22. On Amazon Bedrock and Google Cloud Vertex AI the list extends to whichever older models the platform continues to serve, with retirement dates chosen by that platform.